"Common Drift and Breaks" is a troubleshooting page in the virtual-agent skill of the Zoom plugin, which lives under `partner-built/zoom-plugin` in Anthropic's knowledge-work-plugins GitHub repository. The plugin is a Claude plugin for planning, building and debugging Zoom integrations. The page addresses five Zoom Virtual Agent problems: the SDK not being ready, a campaign that is configured but not showing, subdomain or login failures, a script tag that loads inconsistently, and use of a deprecated URL command. Each entry gives symptoms, checks or a cause, and most of them give a fix.